**Review of a rollout script for ZDR on Amazon Bedrock**

The script under review enrolls an AWS account in zero data retention (ZDR) for end customers, the businesses a company serves with Claude on Amazon Bedrock. It runs right after the admin accepts the terms:

```bash
aws bedrock put-trusted-access-program-account-enrollment \
  --program-identifier anthropic-zdr-platform \
  --opt-in enabled \
  --region us-east-1
aws bedrock put-account-data-retention --mode none --region us-east-1
```

**Opt-in happens too early.** Anthropic must first approve the AWS account, which can take a few minutes; contact the account team after an hour. Eligible end customers must also be checked and marked, and every ineligible request moved elsewhere. Before opting in, confirm that this reports `eligible`:

```bash
aws bedrock get-trusted-access-program \
  --program-identifier anthropic-zdr-platform \
  --region us-east-1
```

Opt-in has succeeded when the status reads `enabled`.

**The mode changes without a model check.** Mode `none` makes Amazon Bedrock block any model that would store requests or responses. First send the request under "Check a model's effective mode and allowed modes" in AWS's data retention guide, available only on the `bedrock-mantle` endpoint.

**One region isn't enough.** Repeat the check and the mode change in every AWS region you use, and only in accounts that have ZDR. The command shown covers only `bedrock-runtime`; `bedrock-mantle` has its own setting.

**Claude Fable isn't considered.** If the account or project serves Claude Fable, remove the mode change, because `none` can block that model. Contact your Anthropic account team instead.